**Q: When Claude Desktop on 3P repeats a request that our LLM gateway refused, what will I see in the gateway logs, and what ends up on the user's screen?**

In Claude Desktop 18.19841.1 or later, a `400` or `422` with only your gateway's own text can lead to two more requests when the refused request carries thinking blocks. Both pass through your gateway. The first is unchanged, and the second has no `thinking` or `redacted_thinking` blocks in its `messages`. A refusal at a later message can lead to two more requests.

If your gateway refuses every request for one message this way, the user sees the error. Its text can end with `If other sessions work and this one keeps failing, start a new session.`